A procurement officer at a manufacturer with plants on several continents has been asked to find a European software firm that can build custom applications with AI and has experience with international clients. Accedia appears on the Claude Marketplace service partners page in the Select tier, listed as "Accedia (Partner)." It is a European AI and custom software development company, founded in 2012. Accedia describes itself as a trusted technology partner for clients across 20 countries on 5 continents. That founding year and that geographic reach, stated in the company's own listing, give the officer two concrete points to record when comparing Accedia with other firms that help organizations roll out Claude.